A Mac user who wants Claude to create, edit, format or manage Microsoft Word documents can find an extension for that purpose in the Claude plugin marketplace. Those four areas of work, creation, editing, formatting and management, are what the extension enables by letting Claude interact with Word on macOS. The extension is called Word (By Anthropic), and its marketplace page has an "Add to Claude" link.